A developer at a concert-ticket company assumes that sample code for AI shopping assistants will be written only for stores selling physical goods. He wants something that fits seats and events, and he also wants a tool for the staff who manage sales.

Anthropic's commerce agent blueprint covers his industry. It includes reference implementations, meaning working examples a team can build from, for four kinds of platform: retail, travel, telecom and ticketing. Two agents are provided. The shopping agent serves customers inside a company's app or website, and the merchant agent supports the people running the business.

The blueprint also includes a Claude Code plugin to get teams started. He can begin from the ticketing versions of both agents and then work with Claude Code to customize them to his company's catalog and policies.